**Text chunk size in a Claude response stream**

A text chunk is one piece of generated text delivered during a streamed response from the Claude API. Chunks have no fixed size: one can contain multiple words or even complete sentences, and there is no guarantee of exactly one word per event. How much text lands in a given chunk depends on how quickly Claude generates that portion of the response.